To agree to the terms for the Enterprise Frontier Safeguards (EFS) beta on Claude Platform on AWS, find the **Enterprise Frontier Safeguards** card in the Claude Console and click **Accept terms**. Should that button be absent, the same page offers **Open Verification Portal**, and the portal has its own **Accept terms** button. Expect that the portal may first request confirmation of the program requirements. Both paths begin at https://platform.claude.com/settings/programs, the Programs page.